**Ananya Helmich on Anthropic and Claude**

Ananya Helmich, VP of Software Engineering at Slack, is quoted in Anthropic's customer case study on Slack. "Anthropic has been instrumental as we've built our AI solution," she said. On the models themselves, Helmich added: "The exceptional quality and high performance of Claude models empower us to build AI-driven solutions that truly make a difference for our customers."